Priya, a backend developer in Leeds, had a release scheduled for the same day as a developer event in London and could not travel down. A week later she wants to know whether she can still see the talks.

She can. Anthropic's Code with Claude London took place in London on May 19, 2026, and recordings were made available to watch afterward. There are 24 recordings in total. The event page at claude.com/code-with-claude/london announces "That's a wrap on London" and invites visitors to "Watch the recordings and catch everything you missed." The talks are organized by track, so Priya opens the page, picks a track and watches the talks in it. The page's listing shows 9 of the 24 recordings, beginning with the opening keynote.